"Qualified" is the zero data retention (ZDR) eligibility of Claude's structured outputs, and restrictions apply to Covered Models. Under it, neither the prompts that a developer sends nor the outputs that Claude returns are stored. One item is cached: the JSON schema, kept for up to 24 hours since its last use. Strict tool use, switched on with `strict: true` on a tool, falls under the same terms because it runs through the same grammar pipeline.